**In the TypeScript Agent SDK's token usage object, is "fast" one of the service tiers? I'm writing a switch statement and want every case.**

It isn't. The `Usage` type, which carries token usage statistics, keeps tier and speed in two separate fields:

```typescript
service_tier: "standard" | "priority" | "batch" | null;
speed: "standard" | "fast" | null;
```

A switch on `service_tier` needs four cases: `"standard"`, `"priority"`, `"batch"` and `null`. The value `"fast"` belongs to `speed`, which has three possibilities: `"standard"`, `"fast"` and `null`. Both fields share the string `"standard"`, so record the field name next to the value in logs to keep the two apart. Remember the `null` branch in each switch, since either field can be `null`.